Suppose you installed a Claude Code plugin partway through a session, the `/plugin` panel lists it as installed with no errors, and its skills still don't respond. The remaining step is a reload in that session. A reload reports `Reloaded:` followed by how many plugins, skills, agents, hooks, and servers it counted, and it appends `N errors during load. Run /plugin for details.` when a load failed. The command that does this is `/reload-plugins`.